**`allowed_domains.0`: list name plus zero-based position**

`allowed_domains.0` is a locator. In Claude Managed Agents (beta header `managed-agents-2026-04-01`), a format violation in a `web_search` or `web_fetch` domain list yields a 400 `invalid_request_error` that names the list and the position of the bad domain, counted from zero. Take this Python SDK entry:

```python
{"name": "web_fetch", "allowed_domains": ["127.1", "example.com"]}
```

Its first item is an IP address in numeric shorthand, the kind of mistake reported as `allowed_domains.0: IP addresses are not supported; provide a plain hostname like "example.com"`.